An internal dashboard at a game studio tracks Claude work per title. Its developer plans to set a title's count of cloud sessions to zero the moment the matching project is removed from claude.ai. The studio is a Claude Enterprise organization and removes projects with Delete project in the Compliance API, using a Compliance Access Key that holds `delete:compliance_user_data`.

Zero is not a safe assumption. For a project in the new projects experience, Delete project does delete remote sessions along with the project, and a session that is running stops. Some of the project's remote sessions can nonetheless remain after the call. The dashboard can treat a 200 as proof that the project itself is gone, but it should not derive "no sessions left" from that status. A label such as "project deleted, some remote sessions can remain" describes the outcome accurately.